Because a gig-poster app resizes pictures on the phone, its developer must rebuild Claude's sizing rule in another language and needs the exact logic, tall posters included.

Anthropic's reference Python code sets it out. An image costs one visual token per 28x28 patch: `math.ceil(width / 28) * math.ceil(height / 28)`. A size fits only when each side, rounded up to a multiple of 28, is within `max_edge` and the token count is within `max_tokens`. Portrait images are swapped to landscape, solved, and swapped back. The long edge is binary-searched, with the short edge rounded from the aspect ratio and never below 1.

```python
import math

def count_image_tokens(width, height):
    return math.ceil(width / 28) * math.ceil(height / 28)

def resized_size(width, height, max_edge=1568, max_tokens=1568):
    def fits(w, h):
        return (
            math.ceil(w / 28) * 28 <= max_edge
            and math.ceil(h / 28) * 28 <= max_edge
            and count_image_tokens(w, h) <= max_tokens
        )

    if fits(width, height):
        return (width, height)
    if height > width:
        resized_h, resized_w = resized_size(height, width, max_edge, max_tokens)
        return (resized_w, resized_h)

    aspect_ratio = width / height
    lo, hi = 1, width
    while lo + 1 < hi:
        mid = (lo + hi) // 2
        if fits(mid, max(round(mid / aspect_ratio), 1)):
            lo = mid
        else:
            hi = mid
    return (lo, max(round(lo / aspect_ratio), 1))
```

The defaults are standard-tier limits; high-resolution-tier models use 2576 and 4784.